**Q: A colleague handed me a Celigo export they configured, and I'd like a second opinion before we rely on it. Can the Celigo plugin for Claude check it?**

Use the `/celigo-review-config` slash command, part of the Celigo plugin in the Claude marketplace. You paste in the Celigo resource config, and the command reviews it and flags issues against best practices. An export is one of the resource types it accepts. The five that the listing names are flow, export, import, connection, and mapping.